Restricting a secret's power belongs in two places: at the service that issued it, and in Claude Tag. The Claude Tag side is `path_prefixes`, which doesn't replace the service's permissions. Its entries have to start with `/` and can't be `/` alone, or the beta Claude Tag API (Claude Enterprise organizations only) turns them down. Matching goes by leading characters, so `/reports` also catches `/reports-old`, whereas `/reports/` catches what sits under it but not `/reports` itself.